AI should serve the people whom technology affects most, and it should not treat them as an afterthought or a focus group. That view guided the National Domestic Workers Alliance as it created Ask Aya, a Claude-based tool for domestic workers such as nannies, cleaners and home care workers. Alistair Stephenson, the Alliance's Chief Strategy and Impact Officer, calls this approach "dignity-driven AI."